**A certificate naming only the bare tunnel domain is not enough**

Listing just `abcd1234.tunnel.anthropic.com` in a server certificate falls short of what MCP tunnels on Claude Platform (research preview) require, because the Subject Alternative Name has to contain the wildcard form `*.<tunnel-domain>`. The manual Docker Compose flow covers both forms with `subjectAltName = DNS:${TUNNEL_DOMAIN},DNS:*.${TUNNEL_DOMAIN}`. Alongside it go `authorityKeyIdentifier = keyid,issuer` and `extendedKeyUsage = serverAuth`. These three lines make up the extension file `data/tls.ext`.